**`page` and `next_page` in List Memory Stores**

`page` is the optional string query parameter that moves through results of List Memory Stores (`GET /v1/memory_stores`), a beta Claude API endpoint. Leave it out on the first request to get the first page. Each response can include `next_page`, a string to send as `page` on the following request. When `next_page` is `null`, no more results remain.

```bash
curl -G https://api.anthropic.com/v1/memory_stores \
    --data-urlencode 'page=page_MjAyNS0wNS0xNFQwMDowMDowMFo=' \
    -H 'anthropic-version: 2026-10-21' \
    -H 'anthropic-beta: agent-memory-2026-07-22' \
    -H "Authorization: Bearer $ANTHROPIC_API_KEY"
```